**Finding out what a task update changed (Python Agent SDK)**

The names of changed fields come back in `updatedFields`, and a `{"from": str, "to": str}` dict, or None, comes back in `statusChange`. These keys belong to the output of `TaskUpdate` in the Python Agent SDK, together with the `success` bool, the `taskId`, and an `error` that is a string or None.

```python
# output is the TaskUpdate output dict
print(output["taskId"], output["success"], output["updatedFields"])
change = output.get("statusChange")
if change:
    print(change["from"], change["to"])
```

From Claude Code v2.1.268, models beyond Claude Opus 4.7, Claude Sonnet 4.6, Claude Haiku 4.5 and earlier ones get this tool only by opting in.